**The model dropdown as a fix for skipped skill commands**

The model dropdown in VS Code's Copilot Chat is the control to try when an Agent Skill's terminal command does not get run. Tool-use reliability, meaning how dependably a model follows skill instructions and runs commands, varies across models. Some do so consistently, while others may attempt to answer on their own. If the agent replies to "Roll a d20" without running the terminal command from the dice-rolling skill `roll-dice`, the user can select a different model from the dropdown.